**The "chat" that is really a Cowork task**

Scrolling her sidebar in Claude Desktop, Amara, a logistics coordinator on Claude Max, sees a weekly shipment summary listed among her conversations. Since chats move when she joins her company's organization, she assumes the summary will too.

It may be a Cowork task in the cloud. Those tasks, including scheduled tasks, don't move when a personal Claude account migrates to a Team or Enterprise organization. On Pro, Max, and Ultra plans, Cowork tasks started since October 6, 2026 run in the cloud, even in Claude Desktop. They sit beside chats, which makes them easy to mistake for chats.

Cloud tasks left in the personal account are deleted with it per Anthropic's data retention practices. Amara should identify her Cowork tasks and download any files or outputs she wants to keep before she migrates.